A corporate development manager has gathered notes on a possible acquisition: where it is based, when it began, what it sells and how it stands against rivals. She wonders how Claude will sort them on a one-page summary. The fsi-strip-profile skill, part of the investment-banking plugin in Anthropic's anthropics/financial-services repository, builds such company profiles with four quadrants on the first page, and the upper two cover this material.

The top-left quadrant is Company Overview. It holds the headquarters, the founding, key stats and a business summary. The top-right quadrant is Business & Positioning, which covers revenue drivers, products and services, competitive position and growth drivers. Her notes on location and founding go to the left, and those on products and competitors go to the right. Both quadrants present their content as bullets.